**Worked example: reading lines from the oncall-kit `alerts-channel.md` fixture**

The file `test-fixtures/corpus/alerts-channel.md`, in Anthropic's anthropics/oncall-kit repository on GitHub, is a made-up history of a #ci-alerts channel. Its title labels it a fictional test fixture, meaning sample data for testing, so every date, alert and incident number below is invented. Three kinds of line appear in it.

The most common kind links an alert to an incident:

```
[2026-05-07] 🔔 `ci-failure-rate` FIRING → thread: INC-2002
```

From left to right, the line gives a date, the alert's name, the state FIRING and the incident thread that the alert points to, here INC-2002. The same alert can recur against different threads. `mq-depth`, for example, points to INC-2012 on 2026-05-05 and to INC-2013 on 2026-05-10.

A second kind records an alert that produced no incident:

```
[2026-05-06] 🔔 `ci-disk-pressure-warning` FIRING → auto-resolved 9m later, no action, no incident
```

In the fixture, `ci-disk-pressure-warning` fires six times, and each time it resolves on its own nine minutes later with no thread attached.

The third kind occurs only once and is not an alert firing:

```
[2026-06-28 12:04] 🤖 auto-bisect: trunk failure introduced by PR #8804
```

This entry includes a time of day and attributes a trunk failure to a pull request, which is as fictional as the rest of the file.

The fixture belongs to the On-Call Kit, an unmaintained reference implementation in which Claude investigates alerts in an incident channel and a human decides the response. Its lines should never be cited as evidence of real incidents.